**`src/platforms/<module>/mod.rs` in the `anthropic` crate**

`src/platforms/<module>/mod.rs` is the file in the Claude API Rust SDK's crate that shows how to set up one cloud platform, with `<module>` replaced by the platform's module name, such as `bedrock_mantle`. After installation, the crate source sits under `~/.cargo/registry/src/`. Every supported platform has its own client in `anthropic::platforms` and a Cargo feature to enable, for example:

```bash
cargo add anthropic --features bedrock
```